Half of Fatima's fleet enforces her central deny rules in Claude Desktop's Code sessions, and the other half doesn't. The second half consists of Macs that carry an MDM profile with Claude Code settings.

That profile counts as Claude Code managed settings, like a `managed-settings.json` file or a Windows registry policy outside `HKCU`. On such computers, Code sessions ignore most of the JSON from the Enterprise Admin Console's **Claude Code** page. Fatima fixes this by adding one setting to the managed settings on those computers:

```json
{
  "parentSettingsBehavior": "merge"
}
```

The JSON's hooks and restrictions apply in Code sessions in Claude Desktop 19.56994.0 or later.

Hooks need a second look. If the managed settings also set `allowManagedHooksOnly` to `true`, the JSON's hooks don't run in Code sessions on those computers. Fatima then adds her hooks to the managed settings too.